Support staff at a bike-rental company keep asking how often the pricing-exceptions note, which their Claude Managed Agents assistant maintains, has been touched. The developer needs a quick script that prints the life story of that one file out of the many the assistant keeps.

The file is a memory in a Managed Agents memory store (public beta), and each change to it left a memory version, an immutable `memver_...` snapshot. In the Python SDK, `memory_versions.list` takes the store ID as its first argument, and the `memory_id` filter restricts results to a single memory:

```python
# store: the memory store; mem: the pricing-exceptions memory
for v in client.beta.memory_stores.memory_versions.list(store.id, memory_id=mem.id):
    print(f"{v.id}: {v.operation}")
```

Each line gives the version's ID and its operation, which is `created`, `modified` or `deleted`. The most recent change prints first, because the list is ordered newest-first.